Running a twelve-person bakery, Tomas handles payroll, ordering and hiring himself. There is no HR department. He wonders why the hiring-screener skill in Anthropic's small-business plugin is so strict about scoring applicants only against the rubric, the skills, experience and requirements in his job post.

The skill's fair-screening reference gives a legal reason first. It states that screening decisions turning on age, sex, race, national origin, disability, religion, or several state-protected characteristics are unlawful. It adds that a small-business owner without an HR department "is exactly the person most exposed and least equipped to defend it."

Tomas fits that description. The skill has Claude keep every point tied to a requirement he stated, so none of those characteristics decides who advances. The plugin says it does not provide legal or HR advice, and its outputs should be reviewed by the owner and, where appropriate, a qualified professional.